**A license that `plugin.json` never declared**

A plugin's manifest may show a `license` even though `plugin.json` has none. The Plugins API for Claude Enterprise can take it from a top-level `SKILL.md` whose frontmatter declares components under a manifest key like `mcpServers` or `commands`. Those component keys come along, as do `version` and `description`, while `hooks` remain part of the skill. Setting the value in `plugin.json` overrides the frontmatter, because that file takes precedence in this manifest merge.